Seeing api.github.com refused with the code `outside_ceiling` is the expected outcome in the claude-quickstarts `openshell-policy/` demo. Since the breaker halts a session at three, that refusal shows up twice at most. The same run approves and promotes example.com, starts a second session that requires no proposal, and performs a shrink dry run. The ledger, `state/ledger.jsonl`, and `make status` record each decision, including `gateway_draft` entries: OpenShell drafts a rule per denied connection, and these are turned down without being read and leave the breaker's count alone. The target that runs this sequence is `make demo`.